Twenty test prompts are the starting material when Claude tunes a skill's description so that the skill is invoked at the right times. Between 8 and 10 of them ought to invoke the skill, and between 8 and 10 ought not to. Each becomes one object in a JSON array, holding the prompt text under `query` and a true or false label under `should_trigger`, as in `{"query": "another prompt", "should_trigger": false}`. Anthropic's skill-creator skill, in the claude-plugins-official repository on GitHub, calls these prompts trigger eval queries and makes generating them the first step of description optimization.